**`tool_result_meta` on user messages**

`tool_result_meta` is a sidecar, meaning extra structured data attached to a message, that version 0.3.216 of the Claude Agent SDK for TypeScript added to user messages. It has two fields, `non_execution_kind` and `user_feedback`. Consumers use them to classify tool calls that were denied, interrupted or cancelled, with no need to string-match the prose of the tool result.